Kwame wants an agent to repair failing tests overnight while nobody is at a keyboard. An unattended run cannot depend on someone approving each file read, edit or shell command.

In the Claude Agent SDK, listing tools in the allowed-tools option auto-approves them with no prompting, so the agent runs autonomously. The option is `allowed_tools` in Python and `allowedTools` in TypeScript:

```python
from claude_agent_sdk import ClaudeAgentOptions

options = ClaudeAgentOptions(
    allowed_tools=["Read", "Edit", "Bash", "Glob", "Grep"],
    max_turns=30,
)
```

```typescript
const options = {
  allowedTools: ["Read", "Edit", "Bash", "Glob", "Grep"],
  maxTurns: 30
};
```

Kwame passes these options to `query()`. Since `Bash` and `Edit` calls then proceed without a prompt, the turn limit is there to prevent a runaway session, and a `PreToolUse` hook, a callback that fires before a tool executes, can block dangerous commands.